"Making the same correction twice" is a gotcha, or failure mode to avoid, listed for the outreach-composer skill in Anthropic's small-business plugin. It describes what happens when a business owner fixes something in a draft and the same thing turns up again in later drafts. The example given is an owner who has to strike "just following up" out of every batch of outreach emails. That owner concludes that the skill is not learning and goes back to writing by hand.